The AI-native SDLC playbook on Claude Academy gathers many of the real best practices that Anthropic's Applied AI team carries out every day for customers. SDLC means software development lifecycle, which is the subject those practices address. The guide was written to be practical and actionable, and it consolidates many of the team's practices rather than claiming to contain all of them.